**How to build and bundle an artifact with web-artifacts-builder**

These steps follow the web-artifacts-builder skill in Anthropic's anthropics/skills GitHub repository, which is used to build multi-component HTML artifacts for claude.ai.

**1. Create the project.** Run the initialization script with a project name, then move into the new directory:

```bash
bash scripts/init-artifact.sh <project-name>
cd <project-name>
```

The result is a new, fully configured React project. It has React and TypeScript set up via Vite, Tailwind CSS 3.4.1 with the shadcn/ui theming system, and `@/` path aliases. More than 40 shadcn/ui components come pre-installed, all Radix UI dependencies are included, and Parcel is configured for bundling through a `.parcelrc` file.

**2. Edit the generated files.** While designing, follow the guideline that the skill marks "VERY IMPORTANT". To avoid what is often referred to as "AI slop", stay away from excessive centered layouts, purple gradients, uniform rounded corners and the Inter font.

**3. Check for `index.html`.** Bundling requires that the project have an `index.html` in its root directory.

**4. Bundle the app.** Run:

```bash
bash scripts/bundle-artifact.sh
```

This writes `bundle.html`, a self-contained artifact in which all JavaScript, CSS and dependencies are inlined, meaning placed inside the HTML file itself.

**5. Share it.** Because `bundle.html` is self-contained, it can be shared directly in a Claude conversation, where the user views it as an artifact.